**Keeping dashboard launches out of Claude Code session totals**

Running `claude agents` opens a local dashboard process, and Claude Code's OpenTelemetry session counter records that launch even though it isn't a conversational session. To chart conversations alone, exclude data points whose start type is `"agents_view"`, which leaves `"fresh"`, `"resume"`, and `"continue"`. The attribute to filter on is `start_type`, and it belongs to `claude_code.session.count`, the metric that goes up each time a session starts.